**Writing speed as the basis for Claude Sonnet 5.6 estimates**

Approximate writing speed is a figure that the API passes to Claude Sonnet 5.6 in a system prompt note, and the model draws on it for rough time estimates. When you hand the model a task, its estimate usually assumes that it will be doing the work itself. Its plans might also omit timelines and waiting periods, such as those in a rollout. A prompt that needs a timeline should request one and state who will carry out the work.